A mobile developer for a veterinary clinic group already has live chat working through Zoom Contact Center. She now wants pet owners to be able to book a call back, and she is unsure whether the identifier she used for chat works there too.

According to the `build-zoom-contact-center-app` skill, part of the partner-built Zoom plugin in the anthropics/knowledge-work-plugins repository, the value depends on the flow. The second step of the skill's lifecycle pattern is to build a channel item, and two identifiers appear in that step:

- `entryId` for chat, video and ZVA
- `apiKey` for scheduled callback and campaign flows

Her chat channel item is built with `entryId`. The call-back feature is a scheduled callback, so its channel item is built with `apiKey`, as a campaign flow's would be.